The public footprint of 50M+ engineers is one of the data sets claimed in a Claude marketplace listing, alongside community and event activity, granular technographics, and real-time buying signals that extend to users posting anonymously. The claim belongs to Onfire, an AI revenue-intelligence platform for selling to technical buyers, which presents these four sources as its proprietary external data.